The last model in a backup chain can block a Claude API request even when the first model would have answered. If the request forces tool use, uses async tools or includes `system` messages, each named backup has to handle that feature. An image marked `"oversized_image": "error"` is measured against all of them, and the error reports a size that suits the whole group. The reason is that the server-side fallback beta validates a `fallbacks` list, after settings resolve, against every named model before anything runs.